Extended thinking in a Python Agent SDK session can be set up in three ways. Leaving the decision about when to think to Claude is `type: "adaptive"` (`ThinkingConfigAdaptive`). Fixing a token budget is `type: "enabled"` together with a mandatory integer `budget_tokens` (`ThinkingConfigEnabled`). Switching thinking off is `type: "disabled"` (`ThinkingConfigDisabled`), which takes effect only if the model and provider permit it. The union of these three `TypedDict` classes is named `ThinkingConfig`.

```python
{"type": "adaptive"}
{"type": "enabled", "budget_tokens": 20000}
{"type": "disabled"}
```